**`memory_precondition_failed_error`: just resend?**

*My Python job updates memories in a Claude Managed Agents memory store with a hash check. Occasionally it gets a 409 with this error. I treat it as a transient glitch and resend the identical request. Correct?*

Resending unchanged is the wrong fix. In memory stores (public beta), `409` with `memory_precondition_failed_error` means the `content_sha256` precondition on `memories.update` didn't match: the hash you sent differs from the memory's current content hash, as happens when another writer gets there first. Re-read the memory and retry against the fresh state:

```python
mem = client.beta.memory_stores.memories.retrieve(memory_id, memory_store_id=store.id)
```

Reapply your edit to the new `mem.content`, then call `update` again with the new `mem.content_sha256` in the precondition.